SEP-414, created on 2025-04-25, was written to close a gap in the Model Context Protocol (MCP) specification. Propagating OpenTelemetry trace context through the `_meta` field had been documented elsewhere, but not as an MCP specification. The proposal gave several benefits of writing it down: interoperability across existing and new implementations, protection against differing interpretations of the convention, and a way for dependent proposals and for SDKs inside and outside the MCP organization, such as Logfire and ToolHive, to complete their work.